**Q: How many web searches did my agent run? Is that tracked anywhere on the session?**

Claude Managed Agents (beta) reports this in `usage.server_tool_use` on the session object. That object holds cumulative usage of server-executed tools across all turns, with two optional counters: `web_search_requests` for server-executed web search requests and `web_fetch_requests` for server-executed web fetch requests. A session with three searches and no fetches shows:

```json
"server_tool_use": {
  "web_fetch_requests": 0,
  "web_search_requests": 3
}
```

`server_tool_use` is optional and can be null. It stays absent until server-tool tracking is available for the session, so check that the object exists before reading either counter, and don't treat its absence as a count of zero.